Priya runs the platform team at a logistics company whose software already lives on Azure. Her developers want to put an AI agent into production, and she does not want to set up a separate sign-in system, payment arrangement and set of controls for one more vendor.

Claude in Microsoft Foundry addresses this situation. Claude, Anthropic's family of AI models, is now generally available in Microsoft Foundry. Customers can build production applications and enterprise agents with Claude there, using the Azure authentication, billing and governance they already have. For Priya's team, the agent would be built with Claude in Microsoft Foundry, and the sign-in, billing and governance would be the Azure ones the company uses today. Anthropic describes the offering as a way to deploy frontier AI solutions "using your existing Azure ecosystem."